A newsroom wants every article in its archive tagged with Claude API requests, and cares about when the whole job ends. Articles that don't depend on each other can be processed simultaneously, and several short ones can share a request if the tagging task permits. The job's duration is then bounded by rate limits. Sharing a request changes the model's input, so an eval should verify that each article's tags hold their quality. These two levers are concurrency and packing.